**Continuing another account's session with `claude -p`**

A `claude -p` run can stop before it continues a session when that session came from a different account or a different API key. Claude Code began rolling out this behavior with version 2.1.341 (December 9, 2026), so it did not necessarily reach every installation at once. There are two ways to let the run go ahead: pass the flag `--allow-account-switch`, or set `CLAUDE_CODE_DISABLE_ACCOUNT_DIALOG=1`.